When a memory in a Claude Managed Agents memory store (public beta, text files that persist across sessions) already exists and needs new text, a new location, or both, the developer identifies it by its `mem_...` ID. Paths address only the creation of new memories through `memories.create`. For the existing one, the Python SDK method is `memories.update`:

```python
client.beta.memory_stores.memories.update(
    mem.id,
    memory_store_id=store.id,
    content="CORRECTED: Always use 2-space indentation.",
)
```